**Platform requirements of the Claude Code advisor tool**

The advisor tool, a deprecated Claude Code feature that lets Claude consult a second and typically stronger model, requires one of three platforms:

- The Anthropic API
- Claude Platform on AWS, with Claude Code v2.1.300 or later
- Claude Models on Google Cloud (Anthropic managed), with Claude Code v2.1.300 or later

It isn't available on Amazon Bedrock, Google Cloud's Agent Platform, or Microsoft Foundry.